**What the user is asked before a real nf-core run**

Two choices go to the user for confirmation ahead of a run on real sequencing data: which reference genome to use, and how to set the pipeline's own option. That option differs by pipeline, being the aligner in rnaseq, the tools in sarek and read_length in atacseq. Claude is told to ask for this confirmation by sub-step 5b of the nextflow-development skill, found in the bio-research plugin of Anthropic's knowledge-work-plugins repository.